An enterprise versioning strategy for Agent Skills on Claude Platform has four parts:

- **Production:** pin each Skill to a specific version.
- **Development and testing:** use latest versions to validate changes before promotion.
- **Rollback plan:** keep the previous version, and revert to the last known-good version immediately if a new one fails evaluations in production.
- **Integrity verification:** verify checksums of reviewed Skills at deployment time, and sign commits in the Skill repository.